The workload identity provider and the IAM bindings in Google Cloud hold Google's side of the trust for a Claude Tag Google Cloud identity connection. Removing the identity from the **Cloud roles** table stops Claude from using it, and ending the trust on the Google side is a separate step: delete the provider or remove the IAM bindings. If you added VPC Service Controls rules for the identity, remove those as well, but only the ones that nothing else uses.